The `BetaManagedAgentsDeletedSession` object, returned by the Claude API's beta Delete Session (Amazon Bedrock) endpoint, includes the fields `type` and `session_id`. The value of `type` is `"session_deleted"`. The `session_id` field is a string containing the ID of the Managed Agents session that was deleted. Those two fields look like this in a response:

```json
{
  "session_id": "sesn_011CZkZAtmR3yMPDzynEDxu7",
  "type": "session_deleted"
}
```

The full object also has an `id` field, which is deprecated.